Every Monday, the outgoing on-call engineer on a fintech infrastructure team is supposed to write notes for the next person. Some weeks the notes are two lines; other weeks they never appear, and the incoming engineer scrolls back through seven days of alerts.

Claude Tag can post the handoff as a scheduled routine, a task it repeats at a set time. It builds the handoff from the week's alert threads in the on-call channel, so the next person starts with what happened and what is still open. The message that sets it up should include a time zone. The team lead might write: "@Claude, every Monday at 9:00 a.m. Pacific Time, post the on-call handoff for the incoming engineer from this week's alert threads."